A law librarian is writing a quick reference for researchers who use Claude for patent questions. She wants the exact names of the searches their patent connector offers, so that colleagues can recognize each one.

The DeepIP connector for Claude has seven search tools, as named in its Claude marketplace listing:

```
searchAssignees
searchCaseLaw
searchGermanCaseLaw
searchNpl
searchPtabDecisions
searchStandards
standaloneSearch
```

DeepIP is an AI patent intelligence platform. The listing says its connector lets Claude search patents and assignees, case law including German federal case law, non-patent literature, telecom standards, and decisions of the PTAB (the Patent Trial and Appeal Board of the US patent office). It also offers keyword prior-art search.

Her reference can add that these seven are part of a list of 17 tools and that every tool on the connector is read-only retrieval. Researchers need a DeepIP account to sign in.